Before trying a new tool, Tomás, who leads a mobile game's backend team, wants to know what the first session will ask of him. His aim is to make automated reviews better at spotting the mistakes his team keeps repeating.

The first run of `/eval-builder` in Claude Code (public beta, v2.1.346 or later, Claude subscription) has three steps:

1. **Find past bugs.** Claude finds pull requests that introduced a bug the team later fixed, and saves them as a test set.
2. **Test the review.** The `/code-review` command reviews each pull request as it was when merged, and Tomás sees which bugs it catches.
3. **Fix the gaps.** Tomás adds a rule to `REVIEW.md` for the missed bugs, then runs the test again to see whether the rule helped.

Writing the rule and rerunning is his part, though he can ask Claude to suggest a rule.